Slack renders no pasted chart source, so a figure has to reach an incident thread as an image file. Claude therefore does the whole job: it pulls data using the tools available in its session, draws the figure with matplotlib or a similar plotting library, writes a PNG and uploads it, putting multiple images into one file-upload call and never making a separate call for each. This procedure is set out in the charts reference of Anthropic's claude-tag-oncall plugin.